**I copied the starter skill from Claude Code's "Create your first plugin" guide, so I figured Claude would pick it up automatically. It only runs when I type the command. Is the template broken?**

The template is working as written. That starter skill includes this line:

```yaml
disable-model-invocation: true
```

With it set, the skill still runs when you type its `/<plugin>:<skill>` command, but Claude won't invoke it in response to an ordinary request. Remove the line from any skill you want Claude to call by itself.

This is the first cause to rule out when a plugin skill never triggers. If Claude still ignores the skill afterward, check whether the description matches how people phrase requests, and then whether it is being truncated.